A developer who drafts marketing copy with the Claude API may have no tests, golden answers or rubric, yet still want to know what lower effort does to the drafts. The useful output is a per-task report placing the draft from each effort setting next to the others, for the developer to read and judge. It uses the full configuration matrix and omits only the pass rate. This is an effort sweep in cost-only mode.